Yuki, a database administrator, asks Claude Code for a SQL migration and receives three paragraphs of explanation wrapped around one block of code. She wants only the SQL. She is also connected to the server over SSH, where her pastes sometimes come up empty.

Claude Code's `/copy` command helps with both problems. It can copy a single code block instead of the whole response, so she can take the migration and leave the explanation behind.

The command also writes what it copied to a file and prints that file's path. The file is a fallback for cases where the clipboard write doesn't reach the terminal, for example over SSH. If pasting produces nothing, Yuki opens the printed path on the machine running Claude Code and reads the SQL from there.